**Q: Claude Approvals classifier with a boolean output. `values: [true, false]`, output named `severity`. OK?**

Neither choice is allowed. In the `def.yml` of a custom classifier for Claude Approvals, which is in public beta for organizations on Team and Enterprise plans, an output must not be named `severity`. Five words are also off limits as values: `true`, `false`, `error`, `incomplete`, and `complete`.

For a two-way answer, use yes and no, and put quotes around both words:

```yaml
outputs:
  breaking: { type: criteria, values: ["yes", "no"] }
```

Write every output name and every value in lower-case letters, digits, and `_`. A name such as `breaking_change` fits that pattern, while `Breaking-Change` doesn't.